**Support reply: "I turned on diagnostics for the bad turn and learned nothing"**

Thanks for sending the request log. Your app calls claude-opus-5-6 through the Anthropic Python SDK, and you added the `diagnostics` object only on turn 7, where prompt caching stopped paying off. The trouble is in turns 1 through 6.

Cache diagnostics, the Claude API feature that locates where two consecutive requests differ, needs something stored from the earlier request. When a request carries `diagnostics`, the API saves a lightweight fingerprint under the `id` of its response. A later request names that `id` in `diagnostics.previous_message_id`. The API then builds a fingerprint for the later request, compares it with the saved one, and returns a `diagnostics` object that describes the first place where they diverge.

Sending the object is how a request opts in. Your turn 6 left it out, so no fingerprint was saved for it, and turn 7 had nothing to be measured against. Please send the object on all turns, including those that look healthy.

The opening request has no predecessor, so its `previous_message_id` is `null` (`None` in Python). This call enables prompt caching and diagnostics together:

```python
import anthropic

client = anthropic.Anthropic()

SYSTEM = "You are an AI assistant analyzing a large document. <document>...</document>"

r1 = client.beta.messages.create(
    model="claude-opus-5-6",
    max_tokens=1024,
    cache_control={"type": "ephemeral"},
    system=SYSTEM,
    messages=[{"role": "user", "content": "Summarize section 1."}],
    diagnostics={"previous_message_id": None},
)
```

From there, build a chain: turn 2 sends `r1.id`, turn 3 sends the `id` of turn 2's response, and each request keeps pointing at the response just before it.